**Q: New to this. What kinds of jobs is the QuickDesign skill for Claude meant for, and what should I keep away from it?**

Claude's `quickdesign` skill, which generates media through the `quickdesign` CLI, lists five kinds of request:

- Talking-avatar or UGC (creator-style) videos, such as "convert this script to a video".
- Multi-segment promos or explainers.
- Image edits and generation: angle change, state change, product on white background, lifestyle composite, brand-kit-styled creatives, and multi-product reference composition.
- Video upscale, bringing 720p / 1080p output to 1080p / 4K.
- Bulk or batch creative production, such as "do this for each of these 5 product photos".

The skill tells Claude not to use it for pure text generation, code edits or search, since those tasks have their own tools.